Which thefts would let someone pose as our end of the link to Claude? A drone survey company's developer needs the answer before deciding who gets access to the deployment host.

For an MCP tunnel in Claude Enterprise, the component at stake is your proxy, which decrypts requests from Anthropic. An attacker can run a proxy that Anthropic trusts and read the requests, OAuth tokens included, with any one of these credential sets:

- A connect token (which authenticates the tunnel client's connection) and a setup token, since the pair lets the attacker add their own certificate authority (CA).
- A connect token and a private key, either your CA's or your server certificate's.
- An Owner's account, because an Owner can create both tokens.

The TLS session from Anthropic to the proxy doesn't stop this impersonation. If any of the three sets could be exposed, follow the tunnel's compromise response.